**When `setup-zoom-websockets` recommends webhooks**

Although `setup-zoom-websockets` is the Zoom plugin's reference skill on WebSockets, it also tells Claude when webhooks are the better fit for receiving Zoom events. It recommends webhooks, which deliver each event as a one-time HTTP POST, in three cases: when a simpler setup is preferred, when there is only a small number of event notifications, and when HTTP infrastructure already exists.